**Q: Does a Python client for Managed Agents async tools need threads, or will one simple loop do?**

If any tool is slow, it needs some form of background work. With async tools, a Claude Managed Agents agent continues while calls run, so your loop must keep reading the event stream. A slow tool called inside the loop stops that reading.

```python
import threading

if event.type == "agent.custom_tool_use" and event.evaluated_permission == "allow":
    threading.Thread(target=run, args=(event,)).start()
```

Here `run` is your function that executes the tool and sends the result. The consequence is that several calls can be in progress at once. If two tools update the same in-memory dictionary, for example, guard it with something like `threading.Lock()`. Also record each call's event ID before starting it, so it runs once.